A team starting a new project on `claude-fable-5-2`, the model ID of Claude Fable 5.2, should decide at the outset what happens after a refusal. With no extra configuration, the refused Claude API request ends there, because nothing falls back automatically. The recommended default for new Claude Fable 5.2 code is to opt in by sending the server-side `fallbacks` parameter, a beta feature sent on the beta messages call with the `server-side-fallback-2026-07-01` header.